**Q: Finance wants to know how to budget for Resumable Messages. Is there a flat price per turn, and are retries free?**

Neither is the case. Resumable Messages (beta, header `resumption-2026-10-08`) lets one Claude turn be completed over several requests, and the Claude API bills every request of that turn that it serves. A retry that the API serves is billed too. If a turn takes an initial request, two resuming requests and one served retry, that makes four billed requests.

Each request is charged at the rates of the model you call, which are listed under model pricing. Teams that reach Claude through a cloud platform should take their figures from cloud platform pricing instead.